An autonomous agent cannot stop for approval before every web search. In the Claude Agent SDK for Python, read-only tools like `Read` are permitted by default, while other tools stay available yet need approval first. To let Claude run a given tool without that approval step, name it in the `allowed_tools` option of `ClaudeAgentOptions`:

```python
from claude_agent_sdk import ClaudeAgentOptions

options = ClaudeAgentOptions(model="claude-opus-5-5", allowed_tools=["WebSearch"])
```